**Q: I'm new to instrument data formats, so forgive me if this is obvious. If ASM JSON already holds everything about my experiment, why would anyone convert it into a plain table?**

Many systems need flat tables, and ASM is not flat. The flattening guide of the instrument-data-to-allotrope skill, in Anthropic's Bio-Research plugin, describes ASM as "semantically rich but hierarchical". It lists four uses that call for a 2D table instead. The first is import into a LIMS (laboratory information management system), with Benchling, STARLIMS and LabWare named as examples. The second is analysis in Excel or as CSV. The third is loading the data into a database, and the fourth is quick visual inspection.